**Q: It looks to me as if the Linkly connector has two sets of webhook tools, one with "link" in the name and one without. Did I read that correctly?**

You did. The Linkly connector for Claude has six webhook tools, and their names fall into two parallel groups of three. One group consists of `list_webhooks`, `subscribe_webhook` and `unsubscribe_webhook`. The other group adds "link" to each name: `list_link_webhooks`, `subscribe_link_webhook` and `unsubscribe_link_webhook`. Each group has a list tool, a subscribe tool and an unsubscribe tool. Configuring click webhooks is among the things a user can do after connecting Linkly, a link-management and analytics platform, to Claude, within the user's authenticated Linkly workspace.